A platform engineer connected one more external tool server to an agent session on Amazon Bedrock by sending just the new entry. Afterward the agent had lost the two servers it was already using.

The cause is how Claude Managed Agents on Amazon Bedrock (beta) handles lists in Update Session, `POST /anthropic/v1/sessions/{session_id}`. Both `agent.mcp_servers` (the MCP server list) and `agent.tools` (the tool list) are full replacements: the array in the request becomes the new value. To add a server, she sends the existing entries together with the new one.

Each list has three outcomes. A populated array replaces it, an empty array or null clears it, and leaving the field out preserves it. This body clears the MCP servers and keeps the tools:

```json
{
  "agent": {"mcp_servers": []}
}
```

The session must not be running when either list is updated.